Before her investment club's quarterly meeting, a retired engineer wants one place to study a handful of companies: how their shares have moved, what they told regulators, who owns them, and what the news says. She also wants to screen for new candidates.

The Financial Datasets plugin for Claude is built for researching companies and markets. Its marketplace listing names what it covers: real-time and historical prices, primary-source SEC filings, financial statements and metrics, earnings, operating KPIs (key performance indicators), news, insider and institutional ownership, index fund holdings, interest rates, and stock screening. Share movements fall under prices, regulatory disclosures under SEC filings, and her search for candidates under stock screening. The plugin is added from claude.com/marketplace/plugins/financial-datasets with "Add to Claude".